**I've been building with Claude Code for a while, so a pure demo reel wouldn't do much for me. My understanding is that Anthropic's healthcare webinar also gets into safety and checking outputs. Correct?**

Correct. Anthropic's on-demand webinar "Claude Code for Healthcare: How Physicians Build with AI" includes a discussion of safety and verification in clinical contexts. That part covers how physicians are approaching three things when they build with Claude Code: auditability, compliance and output traceability. The demos are there too. The webinar has live demonstrations of physician-built solutions, showing what practitioners have made with Claude Code and the problems they are solving, both clinical and administrative.